**`tool_use` blocks for tools defined by value**

`tool_use` is the response block through which the model calls a tool, and it takes the same form for a tool defined in a system message as for one declared in `tools`. On the Claude Messages API with the `inline-tools-2026-09-15` beta header, a tool becomes callable from the position of its `tool_definition` onward. With `db_query` defined after the user asks how many orders shipped yesterday, the `content` from `claude-opus-5-6` can include:

```json
{
  "type": "tool_use",
  "id": "toolu_01A09q90qw90lq917835lq9",
  "name": "db_query",
  "input": {
    "sql": "SELECT COUNT(*) FROM orders WHERE shipped_at::date = CURRENT_DATE - 1"
  }
}
```